**Why the deploying engineer prepares a handoff**

Work on a Claude Enterprise MCP tunnel is split by role: the engineer runs the deployment, while steps in claude.ai belong to an Owner or Primary Owner. Adding custom connectors happens in claude.ai, so it falls on the Owner's side. To keep that step from stalling, the engineer passes along each server's address (for example `https://docs.abc123.tunnel.anthropic.com/mcp`, the connector URL), says which authentication settings to select, and includes any OAuth client ID.